# Who Can Start Claude in the Claude Code GitHub Action

The Claude Code GitHub Action (`anthropics/claude-code-action`) answers questions and implements code changes on pull requests and issues. Before any of that happens, something has to trigger it, and several rules decide which triggers count.

**Write access is the entry requirement.** Only a user with write permissions on the repository can trigger Claude. The rule is a security feature meant to prevent unauthorized use. When Claude reports that you lack permission, check that the commenting account has at least write access.

Write access matters in a second place as well. A request can instruct Claude to run tests locally before it commits, but this is unavailable on pull requests whose author does not have write access. Pull requests from forks need `allow_fork_prs: "true"`, and the action's FAQ points to its Security document for another way to get test results on them.

**Workflows cannot trigger workflows as `github-actions`.** An @claude comment posted by an automated workflow with the `GITHUB_TOKEN` generated in that workflow starts nothing. GitHub stops the `github-actions` user from triggering subsequent GitHub Actions workflows, a security feature that prevents infinite loops. To get the comment through, post it with a Personal Access Token (PAT), which acts as a regular user, or with a separate app token of your own.

**Assignment depends on the kind of repository.** In a public repository, assigning @claude to an issue should work without trouble. A private organization repository only lets you assign users who belong to your own organization, and Claude is not one of them. The workaround in that case is to make a custom user.